**Decision guide: keep the default or set a custom retention period on Claude Enterprise?**

Custom data retention controls govern how long Claude stores an organization's conversation and project data. These questions lead to the right action.

**Is the organization on an Enterprise plan?** The controls are available to Enterprise plan customers, and everything below assumes that plan.

**Should chats and projects stay with no end date?** Then no action is needed. Without a custom retention period, the organization's data is retained indefinitely, which is the default.

**Should inactive chats and projects be removed after a fixed time?** Then set a custom period. The task has three parts: logging in to the Owner account of the Enterprise plan, setting a retention period of at least 30 days, and saving the changes.

**Who makes the change?** The person needs one of two roles, Primary Owner or Owner. A team member without either role has to take the request to someone who holds one.

**Is there older data that people still want?** Settle this before saving. A modification of the retention settings takes effect on stored data at the moment of the save: whatever falls outside the new period is deleted immediately and cannot be brought back. For an organization that has kept the indefinite default so far, the first saved period applies to all the older data it has accumulated. Shortening an existing period calls for the same check.